A game narrative designer has to tell his two studio partners whether AI will play any part in writing their next title. His notes are scattered, and he wants a short statement that he can defend. The Decision Memo exercise in Claude Academy's AI Fluency for Creative Work course produces exactly that.

The exercise belongs to the Delegation and Diligence lesson. He takes one real project, runs it through the full outer loop, and ends with a one-page decision he can stand behind. The starting position is no AI, and the analysis determines whether and how he opts in, so AI enters the game's writing only if his reasoning leads there. The lesson supplies his tools: Problem Awareness, Platform Awareness and Task Delegation, along with the Creation, Transparency and Deployment Diligence checks.